**`usage.fallback_credit.status`**

`usage.fallback_credit.status` in the beta Claude Messages API says whether the fallback-credit reprice was applied to the response's billing after a retry with a `fallback_credit_token`. It is a union discriminated on `type`. With `redeemed`, the retry is billed as if the conversation had been on the retry model all along, and this includes the case where the shift is zero because there was nothing to move. With `not_applied`, no reprice took place and the `reason` field explains why.